**First project in the Claude app: what goes in at the start?**

I'm new to this. I just created a project for my thesis. Should I drop my source papers into each chat when I need them, or is there somewhere better?

**Answer:** Upload your core working documents to the project knowledge section right as you set the project up. Claude caches documents uploaded to a project, keeping them ready for future use, and referring to them again while they remain cached counts less against your usage limits than new content would. You can then ask many questions about those papers with fewer messages than if you uploaded them each time. After a long stretch of inactivity the cache expires, and your next message counts the material in full.